**Code execution environment for Skills: claude.ai and Claude API**

The code execution environment is where Agent Skills run. It offers filesystem access, bash commands and code execution, but its package limits depend on the platform.

| Platform | Packages and network |
|---|---|
| claude.ai | Can install packages from npm and PyPI and pull from GitHub repositories |
| Claude API | No network access and no runtime package installation |

A Skill script that depends on fetching a library at run time therefore cannot do so on the Claude API.